Keys under Centralized Management are Claude Admin API keys that work across all organizations under a parent organization. When the Admin API key being replaced reads other organizations too, its successor is created this way. Two conditions apply: the parent organization must be enrolled in Centralized Management, and it must include a Claude Enterprise organization. The key is created on the API keys page of admin.claude.com (https://admin.claude.com/api-keys), under **Identity and access**. Where the conditions aren't met, create a key in each organization.